Auto-reload is an optional Claude Console feature that adds API credits automatically when the balance runs low. It is managed in the Console's Billing settings, not in Claude Code. For Pro, Max, and Ultra subscribers using Claude Code, auto-reload applies only when they have chosen to use API credits. Users who prefer to avoid automatic credit purchases can review its status and adjust it in the Console.